**Q: A colleague told me that Meridian Connector for QuickBooks handles receipts, and that it can even fill in our firm's own report layout. That sounded like a stretch to me. Did she get it right?**

She did, on both points. The Claude marketplace listing for Meridian Connector for QuickBooks, a plugin that lets Claude read from and write to QuickBooks Online, says that it can upload receipts and supporting files and attach them to QuickBooks transactions. The listing separately says that the connector can automatically fill in your firm-specific reporting template, meaning the reporting format that your own firm uses. Receipts are the named example for attachments, and other supporting files are included as well.